A crossword publisher runs a Claude agent that compiles puzzle grids using font tools installed on the company's own build machine. Tidying the request code, a developer spots a beta marker and wonders whether it can go, since the agent uses a long-established model, `claude-sonnet-4-6`.

It has to stay. The setup is a self-hosted sandbox in Claude Managed Agents: Anthropic runs the agent, while its tool calls execute on infrastructure the publisher controls. Self-hosted sandboxes are in beta on every model, so the choice of model doesn't lift the requirement. Requests need this beta header:

```text
managed-agents-2026-04-01
```

Beta headers give access to experimental features and new model capabilities before they become part of the standard API. If the developer later moves the agent to `claude-opus-5-5`, a setting made on the agent rather than the environment, the same header value still applies.